**Choosing a command design for a complex, multi-step job**

Some jobs in a Claude Code plugin run through many steps, call on several of the plugin's capabilities, demand specialized analysis, or have to end in a structured output such as a templated report. For work of that kind, the recommended design is one slash command that brings agents, skills and scripts together. The plugin-dev plugin's command-development skill, found in the GitHub repository anthropics/claude-plugins-official, makes this recommendation and names the design a multi-component workflow.